**We run Claude on both AWS and Google Cloud. Can one parser handle the sender of a flagged message for both?** I'd love to avoid two code paths if the shapes line up.

Partly. On Claude Platform on AWS and on Claude Models on Google Cloud (Anthropic managed), the beta Safety Cases API reports the sender as a `federated_actor`, which names the cloud caller. On both, `subject` holds the caller's identifier, so that field can share code.

The `provider` fields are where you branch. Google Cloud gives `provider.project_number`, the project's number. AWS gives `provider.signed_principal`, the IAM principal's ARN, which AWS signs. On any platform, `actor` is `null` when Anthropic recorded no sender for the message.